Earlier thinking survives a trip through your model gateway on self-hosted Claude Managed Agents when two parts of each Claude API request get through: the entire `anthropic-beta` header and the request field `thinking.block_binding`. Configure the gateway to forward them before restarting the servers. If the server uses the `anthropic-messages` gateway format, a server setting is also involved, and the forwarding check comes ahead of it, or turns can fail. Once the check passes, set `inference.thinking_binding` to `true`.